Working with an organization's members on the Claude platform covers five operations: listing them, fetching one by ID, changing a role, removing someone, and signing someone out of Claude. Each has its own endpoint, respectively List Users, Get User, Update User, Remove User and Sign Out User. All five sit under the path below and make up the beta organization Users API.

```
/v1/organizations/users
```